An automatic minor version upgrade on GKE can break self-hosted Claude Managed Agents (beta) sandboxes. The safeguard is a maintenance exclusion blocking such upgrades, but it can't outlast the end of support for the minor version that the cluster runs. Before the exclusion ends, you perform the upgrade yourself with the GKE steps in the chart's install guide. Supported versions are 1.35 and, on the 1.36 line, 1.36.3-gke.1767000 or later. These conditions apply to the `cma-sandboxes` Helm chart.